The `deny_reason` that an AI security server returns with a denied upload usually becomes the first part of the message shown to the member on claude.ai, and the organization's custom blocked prompt message comes after it. This applies to Inference hooks file checks (beta, Claude Enterprise). Display isn't guaranteed: some screens and older versions of the apps can show a general error or no text. The member might also need to remove the refused file before the typed message can be sent.